# Code review: a per-member artifact export that stops too early

The change under review exports per-member artifact activity from the Claude API's beta Get Artifact Activity endpoint. It began from the plain one-day call:

```bash
curl -G https://api.anthropic.com/v1/organizations/analytics/artifacts \
    -H 'anthropic-version: 2026-10-21' \
    -H "Authorization: Bearer $ANTHROPIC_API_KEY" \
    -d 'date=2026-09-01'
```

The author appended `-d 'group_by[]=user_id'` and still saves a single response.

**Comment 1: the script ignores `next_page`.** One request was enough for the plain call, because the ungrouped cube of `artifact_type` and `is_shared` combinations is finite, comes back complete and always has a null `next_page`. Grouping multiplies the cube, and grouped queries paginate.

**Comment 2: `limit` now takes effect.** It sets the page size only for grouped queries. The default is 100 rows and the allowed range is 1 to 1000, so this export may be keeping just the first 100 rows.

**Comment 3: follow the cursor.** Pass each `next_page` string unchanged as `page`, here through the variable `NEXT_PAGE`, until the field is null. The cursor is opaque, and `page` is valid only with `group_by[]`.

```bash
curl -G https://api.anthropic.com/v1/organizations/analytics/artifacts \
    -H 'anthropic-version: 2026-10-21' \
    -H "Authorization: Bearer $ANTHROPIC_API_KEY" \
    -d 'date=2026-09-01' \
    -d 'group_by[]=user_id' \
    -d 'limit=1000' \
    --data-urlencode "page=$NEXT_PAGE"
```

**Comment 4: further breakdowns.** Besides `user_id`, `group_by[]` takes `product` and `rbac_group_id`, with a cap of 100 entries. If group breakdowns are added, do not sum those rows. A user is attributed to every group held at any point in the requested UTC day, so the rows can overlap.

**Comment 5: the version header.** The `anthropic-version` header is optional on this endpoint, so keeping it is fine.